An organization with several teams exporting Claude Code telemetry over OpenTelemetry can separate their data by labeling it with custom attributes. A platform team in engineering might attach `department=engineering`, `team.id=platform` and `cost_center=eng-123`. Those pairs are joined by commas and placed in the `OTEL_RESOURCE_ATTRIBUTES` environment variable. Keep in mind that high-cardinality values on metric datapoints raise storage cost in the metrics backend.

```bash
export OTEL_RESOURCE_ATTRIBUTES="department=engineering,team.id=platform,cost_center=eng-123"
```